A birdwatching trip planner built on the Claude API's Go SDK gives `claude-opus-5-6` the server-executed web search tool to look up recent sightings. Now and then a reply ends with no answer and nothing for the Go code to run, so the developer has been appending a user message saying "please go on."

The stop reason already explains it. `anthropic.StopReasonPauseTurn` means a server-side tool hit its iteration limit. In a manual tool loop this is the first stop reason to check, and the response is `continue`: the request goes out again and the turn carries on. No client tool runs, and no tool-result message is added.

```go
messages = append(messages, resp.ToParam())
if resp.StopReason == anthropic.StopReasonPauseTurn {
    pauses++
    if pauses > 5 {
        log.Fatal("turn still paused after 5 resumes")
    }
    continue
}
pauses = 0
```

Once any response has a container, send its ID on every later request too.